Speakers hand a Claude conference-talk coach their slide decks, their written outlines and a link to the event page. The coach's developer looks through the hillclimb attachment types for one that matches PowerPoint or Word and finds neither.

The right kind is `file`. In the hillclimb state schema (v2) for `state.json`, `file` covers docx, pptx and anything else that has no kind of its own. The event link uses kind `url`. The eval report shows both `file` and `url` attachments as a download/open chip, so a reviewer clicks to get the deck or open the page.

```json
"attachments": [
  { "kind": "file", "ref": "talks/keynote.pptx" },
  { "kind": "file", "ref": "talks/outline.docx" },
  { "kind": "url",  "ref": "https://example.com/event" }
]
```

Like all other kinds, these have a Hide/Show toggle in `report.html`.